A debate club's volunteer developer gives both moderators the same elevated role in their video tool and wonders which of them will end up in charge, and what happens if an audience member shows up early.

Zoom Video SDK settles this from the `role_type` claim in each person's JWT (JSON Web Token) together with join order, as the authorization reference in the partner-built Zoom plugin for Claude lays out:

| role_type | First to Join | Subsequent Joiners |
|---|---|---|
| 1 | Host | Co-host |
| 0 | Participant | Participant |

The first moderator to join with `role_type` 1 becomes host, and the second becomes co-host. An audience member holding `role_type` 0 is a participant whether they join first or later, so arriving early gives them no host status.